A path can be collected at install time as free text, but the `build-mcpb` skill's manifest reference (part of the `mcp-server-dev` plugin in anthropics/claude-plugins-official) advises against that for MCPB bundles, which package a local MCP server with its runtime. It prefers a native OS picker, citing better UX and validation. A picker appears when the `user_config` field has `"type": "directory"` or `"type": "file"`.